**Q: One of my folder names has square brackets in it. Will srt on Windows misread them as a wildcard?**

That depends on whether the entry is a pattern. In a filesystem entry without `*` or `?`, Anthropic Sandbox Runtime (srt) on Windows (alpha) treats `[` and `]` as ordinary characters of the name, so a plain path to your folder works as written. In a pattern, the brackets are read as a character class, the same as on srt's other platforms. The pattern is additionally expanded beneath a folder that has those brackets in its name.